Prompt caching in Claude Code can be switched off for one model without using the all-models switch. For the default Sonnet model, set `DISABLE_PROMPT_CACHING_SONNET` to `1`; for the default Opus model, use `DISABLE_PROMPT_CACHING_OPUS`. The default Haiku model is covered, wherever it runs, by `DISABLE_PROMPT_CACHING_HAIKU`, and Fable models by `DISABLE_PROMPT_CACHING_FABLE`. All of them yield to `DISABLE_PROMPT_CACHING` if that is set. This example turns caching off for the default Opus model:

```bash
export DISABLE_PROMPT_CACHING_OPUS=1
claude
```